**Where each job lives in the `agents` reference implementation**

Talking to the Claude API and executing tools is the job of `agent.py`. Implementing the tools themselves, whether native or MCP tools, belongs to the `tools/` directory. Handling message history and connecting to MCP servers falls to the helpers in `utils/`. Together, this file and these two directories form the full set of three components in the `agents` project of the GitHub repository anthropics/claude-quickstarts, an educational implementation of LLM agents.